Someone holding either the Owner or the Primary Owner role has to be involved when a Claude Enterprise MCP tunnel install needs information from a tunnel's page, for example the correct domain and ID, or the CAs (certificate authorities) listed under **Certificates**. That person, called an Owner in either case, reaches the page in claude.ai through **Organization settings > Tunnels**, located at https://claude.ai/admin-settings/tunnels.